Chrome Origin Trials offer a temporary way to enable SharedArrayBuffer, the JavaScript shared-memory API, when testing the Zoom Meeting SDK for Web. A developer registers at Chrome Origin Trials and adds the token to the page:

```html
<meta http-equiv="origin-trial" content="YOUR_TOKEN_HERE" />
```

No server changes are needed. The Zoom plugin in Anthropic's knowledge-work-plugins repository warns that the method is for testing only, must be renewed every 3 months, and will be deprecated.